**One row under Storage destinations says "Deleting". Is it still an option for a new workspace?**

*I'm picking storage for a fresh workspace and that bucket has the name I wanted.*

You can't use it. In the Claude Console, **Deleting** means that Anthropic is finishing a delete of that storage destination, and a destination in this state isn't usable. This holds for Amazon S3 and Google Cloud Storage buckets alike under Enterprise Frontier Safeguards (EFS), which is in beta.

Choose a different destination for the workspace. One marked **Ready** has passed **Test setup** and isn't used by any workspace. For Amazon S3, the Admin API exposes the Deleting state as `status.type` `draining` with `removal_started` set to `true`, which lets a script exclude it.